**Q: We shipped a broken release of our organization's plugin. Can I roll members back to the previous version over the Claude API, and is there a catch?**

You can, and there is a catch. Update Plugin in the Claude platform's beta organization Plugins API changes which stored version of an organization-owned Plugin is served to members, and rolling back to an earlier version is one use for it.

```
POST /v1/organizations/plugins/{plugin_id}
```

The call pins the served version. After that, versions uploaded through this API are still stored, but they no longer change what members are served. Pinning cannot currently be undone, either through the API or in claude.ai, so a fixed release uploaded through the API will not take over on its own.